**Q: As Organization Admin, can I do the whole EFS setup solo, or do I have to pull others in?**

Enterprise Frontier Safeguards (EFS, in beta) on Claude Platform on AWS involves three roles. Yours covers the Claude Console work: connecting the bucket, turning on EFS for each workspace, and attaching any key. A cloud admin handles the AWS side by running a setup file that comes from the Claude Console; for Amazon S3, that file creates the bucket and a key and gives Anthropic access. The third role starts once setup is done: reviewers from your organization review Safety Cases. Line up the cloud admin and the reviewers alongside your own tasks.